Getting both smaller requests and a cached prompt takes two separate choices on the Claude Messages API. A message thread (beta) delivers the smaller requests on its own. Caching needs either breakpoints that you add yourself or one optional top-level field, shown here in Python with `first` as the previous response:

```python
client = anthropic.Anthropic()

second = client.beta.messages.create(
    model="claude-opus-5-6",
    max_tokens=1024,
    cache_control={"type": "ephemeral"},
    messages=[{"role": "user", "content": "Next step?"}],
    thread={"type": "continue", "previous_message_id": first.id},
    betas=["message-threads-2026-08-12"],
)
```

With neither in place, the thread caches nothing. The field that requests prompt caching per turn is `cache_control`.